A newsroom's fact-gathering agent has grown from one prompt into many steps with server tools. Reading raw log lines no longer shows the engineer what happened in a run, and he wants a platform designed around agents.

LangSmith and Braintrust are both partner destinations for Claude's OpenTelemetry traces. LangSmith is an agent engineering platform, while Braintrust is an active observability platform for agents. They receive traces, each the full record of a request, with spans for steps such as model requests and tool uses.

Server tools and each model run within a request are visible only with API tracing. An Admin enables it by adding a destination in the Claude Console or with the Admin API, on the Claude API, Claude Platform on AWS or Claude Models on Google Cloud (Anthropic managed). Prompts and responses appear only in Full content mode.